# A credential that outlives the turn

A credential that outlives the turn lets the Claude Code engine in a Claude Desktop SSH remote session finish with the device asleep or the app closed. Other disconnect effects, such as stopping at a permission prompt, remain. The approach conflicts with the advice to prefer short-lived tokens. The engine keeps the credential on every host that `sshHostAllowlist` admits and where a user has started a session, and a copy taken from a host works after the engine ends, until it expires or is revoked at the provider or gateway.